While tidying up old build pipelines, an operations lead named Farah remembers a token issuer that her team retired in the spring. She pulls the list of issuers for her Anthropic organization to check its settings, and the entry is nowhere in the output.

If the issuer was archived, this is expected. The Claude API's List Federation Issuers endpoint excludes archived issuers by default, because its optional boolean query parameter `include_archived` defaults to false. Setting it to true brings them back into the results:

```bash
curl "https://api.anthropic.com/v1/organizations/federation_issuers?include_archived=true" \
    -H 'anthropic-version: 2026-10-21' \
    -H "Authorization: Bearer $TOKEN"
```

`$TOKEN` stands for an OAuth access token with the `org:admin` scope; an Admin API key will not be accepted. Issuer objects in the example response include an `archived_at` field.